**Briefing: data retention and Claude Opus 5.6**

On Dec 21, 2026, Anthropic published a changelog entry titled "Claude Opus 5.6 requires data retention by default." The entry is filed under the Engineering department and the API account type, and it concerns the model whose ID is `claude-opus-5-6`.

**The announcement.** Data retention is a default requirement of Claude Opus 5.6. According to Anthropic, the requirement holds on both routes to the model: using it directly from Anthropic and using it through a cloud provider.

**Who should take note.** The entry's advice is addressed to customers who have zero data retention, abbreviated ZDR. Having ZDR does not by itself mean that a customer can use it with Claude Opus 5.6, since that depends on eligibility.

**What happens on the Claude API.** Anthropic describes a failure that occurs when two conditions are both true: the customer has ZDR, and the customer isn't eligible to use ZDR with Claude Opus 5.6. In that case, requests to the model return an error. The errors continue until the customer turns data retention on.

**Anthropic's advice.** The entry gives ZDR customers one instruction: "If you have zero data retention (ZDR), check whether you're eligible to keep it before switching." The check comes ahead of the move to Claude Opus 5.6 because the model requires retention by default, and an ineligible ZDR customer on the Claude API would otherwise meet errors on its requests.